**PDF form filling as a plan-validate-execute Agent Skill**

The "PDF form filling" example demonstrates plan-validate-execute, the Agent Skills pattern of drafting a structured plan, checking it against a source of truth and executing afterward. The plan is `field_values.json` and the source of truth is `form_fields.json`:

```markdown
## PDF form filling

1. Extract form fields: `python scripts/analyze_form.py input.pdf` → `form_fields.json`
   (lists every field name, type, and whether it's required)
2. Create `field_values.json` mapping each field name to its intended value
3. Validate: `python scripts/validate_fields.py form_fields.json field_values.json`
   (checks that every field name exists in the form, types are compatible, and
   required fields aren't missing)
4. If validation fails, revise `field_values.json` and re-validate
5. Fill the form: `python scripts/fill_form.py input.pdf field_values.json output.pdf`
```